An engineer at a logistics firm is writing the code that carries out pointer movements in an automated browser. Before he parses anything, he wants to know how the destination is described and which tab is meant when several are open.

For the `hover` action of the browser toolset in the Claude API's beta Messages reference, the input `BetaBrowserHoverInput` has two fields. The first, `target`, is a `BetaBrowserClickTarget`: either a viewport coordinate (`type: "coordinate"` with `x` and `y` in viewport pixels) or an element reference (`type: "ref"`) from a prior `read_page` or `find` result. The second, `tab_id`, is an optional string or null, and it defaults to the active tab when omitted.

References are scoped to the tab that produced them and become stale after navigation or a major re-render. This input targets an element in the active tab:

```json
{
  "target": { "type": "ref", "ref": "ref_7" }
}
```